**What stops text returned by a subagent from being treated as instructions for my main Claude Code session?**

Claude Code 2.1.277 changed how a subagent's result is handed to the main agent. The result now arrives under a header that labels it as subagent output, and the result itself is indented beneath that header. According to the changelog, the reason is that text inside a subagent's result then cannot pass as the session's own instructions. If a subagent's result contains a line that is phrased like an instruction, the main agent receives that line inside the indented block marked as coming from the subagent.